The quick reference table in the Zoom plugin's events reference sorts events of the Zoom Video SDK for Web into categories. Session has a single entry, `connection-change`. Participants has three: `user-added`, `user-removed` and `user-updated`. Video has four: `peer-video-state-change`, `video-capturing-change`, `video-dimension-change` and `video-active-change`. The Zoom plugin is a partner-built Claude plugin in Anthropic's knowledge-work-plugins repository, and any listed name is passed to `client.on`:

```javascript
client.on('user-added', (payload) => { /* handle */ });
```